**Can I cancel just a slow advisor consultation in Managed Agents, or does an interrupt have to hit the whole session?**

You can target it. In Claude Managed Agents (beta), each consultation with the advisor model runs in its own thread named `anthropic.advisor`. Send a `user.interrupt` with that thread's `session_thread_id`, and only that consultation is abandoned. A session-level `user.interrupt` sent during a consultation terminates the advisor thread with no advice delivered. A consultation that fails or gets interrupted never fails the agent's turn: the agent receives a generic notice that the consultation failed and continues. The field is `sessionThreadId` in Java, `sessionThreadID` in PHP, and `SessionThreadID` in C# and Go. Amazon Bedrock doesn't provide advisor models.